Storing a bearer token for an MCP server in a vault is the case that the Anthropic Terraform provider's documentation illustrates. The token goes in the write-only `token_wo`, its companion `token_wo_version` is set to 1, and `mcp_server_url` names the server, all under `static_bearer` in `auth`. The vault comes from an `anthropic_beta_vault` resource's `id`, and a `display_name` and `metadata` are included. Both the token and URL shown are placeholders. The resource being configured is `anthropic_beta_vault_credential`:

```terraform
resource "anthropic_beta_vault_credential" "example_beta_vault_credential" {
  vault_id = anthropic_beta_vault.example_beta_vault.id
  auth = {
    static_bearer = {
      token_wo         = "bearer_exampletoken"
      token_wo_version = 1
      mcp_server_url   = "https://example-server.modelcontextprotocol.io/sse"
    }
  }
  display_name = "Example credential"
  metadata     = { environment = "production" }
}
```